**agents-md mod: the seven remaining differences from CLAUDE.md**

The agents-md mod is a plugin shipped inside Claude Code that reads `AGENTS.md` as project instructions, controlled by one option, `instructionFiles`. Its README lists seven ways in which the mod's handling of `AGENTS.md` still differs from how the Claude Code engine handles `CLAUDE.md`. All seven apply only to the two modes that load `AGENTS.md`: `claude-md-or-agents-md`, which is the default, and `claude-md-and-agents-md`. Each one names a fact about the loader that a plugin cannot reach through the events it has today.